A plugin-porting agent for an audio workstation starts editing files right away and asks for expert input only after the damage is done. It also tries to compose a summary to send along with the question.

Anthropic's suggested timing block for the beta advisor tool (type `advisor_20260301`, header `advisor-tool-2026-03-01`, Claude API) addresses both habits. Prepended to the system prompt of the executor, the model doing the work, it presents `advisor` as backed by a stronger reviewer model. The tool takes no parameters, and the conversation history is forwarded automatically. On timing, it says:

```text
If the task requires orientation first (finding files, fetching a source, seeing what's there), do that, then call advisor. Orientation is not substantive work. Writing, editing, and declaring an answer are.
```

The block also requests a call when the executor is stuck, when it is considering a change of approach, and when it believes the task is complete.